Four common needs map to four features on Claude Platform on AWS. Lower latency and cost on repeated tools, system prompts or message history come from prompt caching, offered with a 5-minute TTL, a 1-hour TTL and automatic caching. Using one uploaded document across several requests calls for the Files API. A high-throughput workload suits batch processing. Responses delivered in real time come through SSE streaming, which is fully supported.